**Add to the conversation, never edit it**

Developers building a Claude API agent with thinking should treat the conversation history as something to extend only. Rewording an earlier question or changing an old tool result alters what precedes the thinking blocks that follow it. Those blocks, which hold Claude's reasoning, do not stand independently: each is bound to what came earlier in the history. To steer the agent, put a new message at the end of `messages` instead. The mechanism that creates this link between a thinking block and its prior context is called preserved thinking.